Inheriting a language school's scheduling integration, a developer finds no calendar reminders for any credential and assumes that Anthropic looks after renewals for the link between Claude and the school's server.

For an MCP tunnel in Claude Enterprise, that upkeep belongs to the school. The organization answers for all content and traffic that transits its tunnel. It secures the connect token (which authenticates the tunnel client's outbound connection), the setup token and the TLS private keys with its own secrets-management controls. It also replaces the connect token, the server certificate and the certificate authority (CA) in time, before they expire.

The developer moves the secrets into the school's secrets manager and tracks the three expiry dates. Storage matters because a connect token combined with a setup token or a private key lets an attacker run a proxy that Anthropic trusts and read requests.